For Claude Models on Google Cloud (Anthropic managed), a C# application can provide its workspace ID through the environment variable `ANTHROPIC_GOOGLE_CLOUD_WORKSPACE_ID`. The alternative is `WorkspaceId` on a `GoogleCloudClientOptions` value, which is optional. The Anthropic C# SDK supports this platform through the `Anthropic.GoogleCloud` package, where the client, currently in beta, is named `AnthropicGoogleCloudClient`.

```bash
dotnet add package Anthropic.GoogleCloud
export ANTHROPIC_GOOGLE_CLOUD_WORKSPACE_ID="your-workspace-id"
```